**Q: I thought an MCP server simply inherits everything from my shell. Mine starts under Claude Code, but an environment variable it needs is missing. How come?**

The inheritance is incomplete. Claude Code gives stdio MCP servers its own environment minus the variables that it strips from subprocesses. If the server's config entry doesn't set your variable, and the variable isn't in that passed-along environment, the server starts without it.

Set the variable per server, using `env` inside that server's entry in `.mcp.json`. Values set there don't depend on the environment that Claude Code was launched from, and they don't depend on workspace trust either.